Before launching a line of hiking socks, Noor wants to know what people are posting about trail gear outside of paid advertising. Checking each social site by hand would take her most of a week.

For this she can use Hermoso Ad Research, a read-only plugin in the Claude marketplace. It searches organic content, meaning posts that are not paid ads, on five platforms: TikTok, Instagram, YouTube, Reddit and Threads. That search sits alongside the plugin's reading of running ads in the Meta, Google and LinkedIn ad libraries, so Noor can look at unpaid posts and paid ads with one plugin. Research summaries it produces are written by an AI model run by Hermoso AI. She needs a Hermoso account first; it is free to start.